**Phase names from my workflow run are arriving cut off mid-word. Is my client truncating them, or is that a bug?**

The server does it. In Claude Managed Agents, where dynamic workflows are in beta, a workflow run executes a program the agent wrote, and the run's work is grouped into phases. The server shortens the text on both runs and phases:

| Field | Shortened to |
| --- | --- |
| `name` | 64 characters |
| `description` | 256 characters |

In the C# and Go SDKs the fields are spelled `Name` and `Description`. A 90-character phase name reaches you as 64 characters, while a 200-character description fits whole. If you want labels to arrive intact, ask the agent to keep names and descriptions within those lengths.